**Where a pause lands matters, not only how many there are**

A long wait while the prompt is small forces only a small rewrite, so two sessions with equal numbers of pauses can be billed differently. That explains a near tie on Claude Sonnet 5.5: with 5% of triage turns delayed and the delays hitting small prefixes, Anthropic's runs spanned 2% below to 12% above the 1-hour setting. Repricing the very same tokens at 1-hour rates showed a premium of only about 1% for the Claude API's 5-minute prompt cache setting.